The BWG Global Research plugin for Claude provides nine tools, which its Claude Marketplace listing names in this order:

- `bwg_cancel_event_registration`
- `bwg_forward_schedule`
- `bwg_forward_schedule_changes`
- `bwg_my_registered_events`
- `bwg_register_event`
- `bwg_search_documents`
- `bwg_search_shared_custom_library`
- `fetch`
- `fetch_shared_custom_library`

Seven of the nine names begin with the prefix `bwg_`, while the two fetch tools have no such prefix. The plugin is aimed at investors who want BWG's proprietary primary research inside their AI tools.